Badger Maps (Standard) is an entry in the Claude marketplace on claude.com, found at claude.com/marketplace/plugins/badger-maps-standard. The entry carries an "Add to Claude" option. Its tagline, which is Badger Maps' own description of itself, reads "Badger Maps is the #1 field sales platform." The rest of the entry describes Badger AI, a set of automation features for sales reps who work in the field, and names the tools that come with it.